An eval runner in the claude-api skill's build-eval workflow has three ways to invoke a Claude app. It can call the real entry point directly. It can hit the real prod API or endpoint with test or mock user IDs, which runs the real code path under a test account that is isolated and easy to clean up. Or it can call a thin test-mode wrapper that mocks only prod-touching dependencies (DB writes, outbound emails, external side effects) and leaves the rest real. Pick the one closest to production that is still safe to run N times in a row.